A maintenance supervisor described his plant months ago, and that description still sits in a local notes file, not on a saved page. He asks whether it will be ignored now. Claude for Manufacturing, an unmaintained reference plugin in anthropics/claude-plugins-official, has a fallback for this. Its skills normally take the plant profile from a private `Plant setup: <company>` page or the file at `profile_path`. When there is no page and no file at `profile_path`, they read the `## Plant context` block from `CLAUDE.local.md` in Claude Code, or from the project's memory in Cowork, and treat it as an older profile. A second case covers sessions with no artifact tools, or where a call to them is refused: the skill then uses the files as printed and says nothing about a page.